**Q: I'm writing my first prompt for a sales agent. Surely the safest approach is to map every qualification rule into a flowchart for Claude to follow?**

Anthropic's sales team found the opposite while building its buying agent, the Claude-powered chat agent for prospective customers. Carl Johnson, a sales development leader at Anthropic, summarized the lesson on September 30, 2026 as "Give Claude a goal, not rules." Explaining the agent's goal worked better than a detailed list of instructions. His example was the simple statement "Your goal is to understand customer requirements, qualify prospects, and recommend the best plan," which was more effective than listing every qualification requirement in a flowchart. Johnson's article does not name the Claude model version behind this result.